Developers who would rather not write a Claude API tool's JSON Schema by hand can have it produced from code in five SDK languages. A Ruby developer subclasses `BaseTool`, a Go developer adds `jsonschema` tags to a struct, and a Java developer annotates a class. In TypeScript the starting point is a Zod schema, and in Python it is the function's signature. The SDK feature that performs this automatic generation is the Tool Runner, which is in beta.